**Valid body, real project, unexplained `400`**

When a project tags request to the Claude Admin API (beta) looks well formed yet fails with status `400` and no error code, inspect the ID. Endpoints expect IDs to begin with a particular prefix, and they reject those that don't have one. A known example is the ID pasted from the browser's address bar for a classic project: the ID in a classic project's URL doesn't work here.